A Claude API response that breaks off in the middle of a thought and carries `stop_reason: "max_tokens"` has run into its output cap. That cap comes from the request's `max_tokens` parameter. Since the number is invisible to the model, a lower setting truncates the work without making the model more concise. Developers should treat the parameter as a safety limit and look to other levers for savings.